# Troubleshooting: `"thinking.type.enabled" is not supported for this model` in Claude Code

**Symptom**

```text
API Error: 400 ... "thinking.type.enabled" is not supported for this model. Use "thinking.type.adaptive" and "output_config.effort" to control thinking behavior.
```

**Cause**

The installed Claude Code is too old for the model you selected. It built the request with a thinking configuration that the model no longer accepts, and the API returned a 400.

**Check your version against the model**

| Model | Minimum Claude Code version |
| :- | :- |
| Opus 4.7 | v2.1.111 |
| Opus 4.8 | v2.1.154 |
| Sonnet 5 | v2.1.197 |
| Opus 5 | v2.1.219 |
| Opus 5.5 | v2.1.280 |
| Sonnet 5.5 | v2.1.284 |

Any later version also works.

**Fix**

1. Run `claude update`.
2. Restart Claude Code.

**If the error survives the update**

Look at your release channel. An update on the stable channel stops at the newest stable release, and that release can still fall short of the minimum in the table. Someone on stable who wants Opus 5.5 may update successfully and remain below v2.1.280. Switch to the latest channel first, and then run the update again.

**If upgrading isn't possible**

Run `/model` and choose Opus 4.6 or Sonnet 4.6 in place of the newer model.